**Q: I'm new to supporting schedules. What gets tested on the working capital and debt schedules when using Anthropic's 3-statement-model skill?**

The 3-statement-model skill in Anthropic's financial-services repository gives each schedule two checks. For working capital, accounts receivable (AR), inventory and accounts payable (AP) must tie to the balance sheet. There is also a reasonability check on DSO, DIO and DPO (days sales outstanding, days inventory outstanding and days payable outstanding), which are flagged if they fall outside normal ranges. For the debt schedule, total debt, meaning current plus long-term debt, must tie to the balance sheet, and the interest calculation must tie to the income statement.